A business school student writing about European consultancies wants to know what one Milan data firm says it is aiming for next, and she expects the answer to be more internal tools. JAKALA's stated ambition points outward. Marco Di Dio Roccazzella, Global Managing Director of its Data and AI Business Line, said in Anthropic's case study: "The roadmap is not about adding more AI to JAKALA. It is about making the AI Factory the reference operating model for enterprise AI transformation in Europe."

The AI Factory is JAKALA's flagship offering, a delivery model that combines proprietary data infrastructure, in-house AI products and production agents into a single governed engagement. Claude is its reasoning engine. The student should present the line as an executive's goal for the company and not as a position that JAKALA has already reached.